Every response from a car-repair manual assistant shows an empty result for the check on whether its prompt changed, and the mechanic-turned-developer marks them all as healthy. That reading is right only some of the time.

In cache diagnostics on the Claude API, the feature that compares consecutive requests to explain prompt cache misses, a response whose `diagnostics` field is `null` has three possible explanations. The request may have left out the `diagnostics` object altogether. It may have sent `previous_message_id` as `null`, as on a first turn with nothing to compare. Or a comparison ran and nothing diverged before the last breakpoint, the last point marked for caching with `cache_control`. Only the third case says the requests matched, so he should confirm that the request carried `"diagnostics": {"previous_message_id": ...}` with a real response `id` before counting the turn as unchanged.